Users who worked with a connector went uncounted in chats reached by the session counting change of the Claude Enterprise Analytics API, which is the newer rule for when a chat counts as a session. The repair, live on November 23, 2026, restored most of those users for most organizations, so values can rise or replace a `null`. It applied from the data for November 19, 2026 (UTC) onward without recounting earlier days, and previously exported numbers in that range can differ. The fields are `managed_auth_distinct_user_count` and `individual_auth_distinct_user_count` in Get Connector Usage.